`source_system` is a required string column on every entity tab of the claude-for-manufacturing consolidated dataset, naming the system a row came from. The contract lists eight values: `netsuite`, `infor_m3`, `cmms`, `mes_export`, `historian_export`, `qms_export`, `planning_export` and `manual`. The value `cmms` stands for any CMMS connector. The value `limble` is also accepted from earlier versions of the contract.